# How to connect and disconnect Shop Pay in Claude Duet

These steps apply to Claude Duet, the research preview for Pro and Max plans in the US. Shop Pay is Shopify's wallet, and Claude Duet uses it to pay for purchases you approve.

## Before you start

Skip the connectors directory, because Shop Pay has no listing there. It is built into Claude Duet, so the whole setup happens inside Claude Duet itself.

## Connect

1. Select your avatar in Claude Duet.
2. Select the option to connect payments and pick Shop Pay. On mobile, you can also pick it from the recommended connectors list.
3. Sign in to your Shop Pay account.
4. Approve access.

You don't have to remember to do this ahead of time. If you ask Claude Duet for something that needs a payment, it suggests connecting Shop Pay.

## Disconnect

Removing the wallet also begins at the avatar:

1. In Claude Duet, select your Claude Duet avatar.
2. Select payments, then choose Shop Pay.
3. Select "Disconnect".

## The two paths side by side

| Goal | Start at | Then | Finish with |
|---|---|---|---|
| Add Shop Pay | Your avatar | The option to connect payments, then Shop Pay | Signing in and approving access |
| Remove Shop Pay | Your Claude Duet avatar | Payments, then Shop Pay | "Disconnect" |